Ingrid manages DNS for a furniture retailer. Out of habit she placed a verification record at `_mcp-auth.example.com`, and the developers now report a vague signature error when they log in to publish their Model Context Protocol (MCP) server.

They are using DNS authentication for the official MCP Registry (currently in preview), a domain-based method that relies on a DNS TXT record generated from a public/private key pair:

```text
example.com. IN TXT "v=MCPv1; k=ed25519; p=${PUBLIC_KEY}"
```

An ECDSA P-384 key uses `k=ecdsap384` instead. The record must sit on the apex, the bare domain such as `example.com`. Placement follows SPF style (apex) and not DKIM style (selector). Under a selector like `_mcp-auth.example.com` or `_mcp-registry.example.com`, the registry does not see the record, and authentication fails with a generic signature error. Ingrid moves it to the apex.